An effort cap in Claude Enterprise limits the maximum effort level (how much thinking Claude applies to a response) that members of a role can select, and it is set per model. Admins can also set an effort cap for the whole organization, which is the highest level any role can allow. If a member has multiple roles, the highest effort cap across those roles wins. Claude in Chrome and Claude Security don't support effort restrictions yet.